**Q: We're split between Microsoft Foundry and Google Cloud, and a third team is on Bedrock. Is resending refused Claude batch requests to another model a beta thing on any of these?**

It's listed as stable on all three. Anthropic gives the status "stable" for retrying refused batch requests on seven platforms:

- Microsoft Foundry
- Claude Models on Google Cloud (Anthropic managed)
- Claude Models on Google Cloud (Google managed)
- Amazon Bedrock
- Amazon Bedrock (bedrock-runtime)
- Claude Platform on AWS
- Claude API

The pattern is to find the batch results that a safety classifier declined, which are `succeeded` with the stop reason `refusal`, and send those requests to another model. Your code does this because batches have no server-side fallback.